**Removing a single path from a rule**

How does an administrator take one item out of a list? A museum's digital team lets Claude reach three areas of its collections server: `^/catalog/`, `^/loans/` and `^/drafts/`. The drafts area is being retired, and the developer is hunting for a way to say "remove this one."

In the Claude Tag API (beta, Claude Enterprise organizations only), the rule is a Bundle's domain entry, and its `match` object holds lists such as `ports`, `methods` and `path_patterns`. Any list sent in an update replaces the stored list. Removing an item therefore means sending the items that should remain, in the body of `POST /domains/{domain_id}` under the Bundle's URL:

```json
{"match": {"path_patterns": ["^/catalog/", "^/loans/"]}}
```

The same behavior applies when adding: sending only a new pattern drops the old ones. Lists left out of the request, here `ports` and `methods`, keep their values.